A 3D-printing farm's assistant kicks off print jobs that take hours and reports back that each is still underway. With automatic cleanup of old tool output enabled, the developer notices those job entries remain in the prompt long after the parts are finished.

This is how tool result clearing (`clear_tool_uses_20250919`) treats async tools on the Claude API. Once a tool call has been answered with `status: "running"`, the strategy never clears that call. It never clears any of the call's results either, even after the call has ended, so those tokens stay in the prompt.

Such a call is also left out of the counting. It does not count for `keep`, nor for a `trigger` measured in `tool_uses`. The developer should budget context for these calls separately. The strategy is part of the context editing beta, enabled with the header `context-management-2025-06-27`.